A new grants office is joining the agency's Claude for Government deployment, and Victor, a tenant administrator who manages the deployment across the agency, needs to give it a home of its own. He also isn't sure which teams already exist, and he has been emailing around to find out.

The Organizations page of the tenant admin portal answers both needs. It shows every organization in the tenant, so Victor can check whether the grants office already has one. If it doesn't, he creates a new organization from the same page. The page also opens any organization's admin view, the place where an organization's users, seats, and settings are managed, so he can look inside an existing organization or the new one. Access to the page is limited to tenant administrators, since only they can open the portal.